Help with documentation comments and help with code generation are different degrees of AI involvement, and the Model Context Protocol (MCP) project asks contributors to say which applies. Someone whose agent generated the code must report that extent, and so must someone who used AI only for the comments. This requirement to describe how far AI assistance went, in addition to the fact that it was used, comes from the MCP AI Contribution Policy, which exempts only trivial edits like typo and spacing fixes.